**Q: I'd like my Managed Agents agent to search only our documentation site. Am I right that listing a domain in the Terraform config also covers its subdomains?**

Yes. In the Anthropic Terraform provider's `anthropic_beta_agent` resource, `allowed_domains` is a List of String in the `tools.agent_toolset_20260401.configs.web_search` block. With it set, the web search tool returns only results whose host is one of the listed domains or a subdomain of one. Listing "docs.example.com" therefore admits that host and any subdomain of it.

```terraform
allowed_domains = ["docs.example.com"]
```

One restriction applies: `allowed_domains` cannot be combined with `blocked_domains`, the attribute that excludes domains from results, so a configuration uses one or the other.